Before a Claude Enterprise MCP tunnel serves a new certificate from a certificate authority (CA) that setup added, you need proof that the stored server certificate was signed by the stored CA. The proof is the word `OK` in the output of an OpenSSL 3 `openssl verify` check, run on Helm or Docker Compose. Without `OK`, stop the switch and leave every CA and token unrevoked. Research preview tunnels need release 3.0.0 or later for this repair.